Customer rows from a wine distributor's database sit in memory as a list of records. A script that Claude wrote requested them to rank accounts, and the developer is unsure whether to format them as a readable table first.

No table is needed. In programmatic tool calling, Claude's code calls your tools inside a code execution container (`code_execution_20260120` or later), and your result is passed to that running code. Structured data goes back as a JSON-encoded string in a `user` message:

```json
{
  "role": "user",
  "content": [
    {
      "type": "tool_result",
      "tool_use_id": "toolu_abc123",
      "content": "[{\"customer_id\": \"C1\", \"revenue\": 45000, \"orders\": 23}, ...]"
    }
  ]
}
```

The trailing `...` stands for further rows. The script can parse the string with `json.loads`. While programmatic calls are pending, this message may contain only `tool_result` blocks, with no text added.